**Q: At the moment all my self-hosted agent sessions execute inside the poller's own process. How do I get one sandbox per session instead?**

What you're seeing is the default for Claude Managed Agents (beta): without `--on-work`, `ant beta:worker poll` runs each session and its tools in process. Per-session sandboxes take two pieces.

First, give the poller a script. It then calls that script for every work item it claims from the environment's queue, rather than running the tools itself:

```bash
ant beta:worker poll --on-work ./start-sandbox.sh
```

Second, have the script start a sandbox whose entrypoint is `ant beta:worker run`, the command that handles one claimed session and exits. The poller doesn't set `ANTHROPIC_WORK_SECRET`, the work item's secret for its session, so you have to forward that value yourself.